Claude for Government caps the number of active sessions a user can hold. Each Claude application, such as Claude Desktop, allows up to six, and browser sessions are limited to three in total. When a new sign-in exceeds one of these limits, Claude for Government ends the user's session of the same kind that expires soonest.